When a deployment choice is genuinely ambiguous, the user gets asked; when the decision is straightforward, the plugin takes it automatically with no prompt. That division between the user's decisions and the plugin's applies across a guided workflow for deploying applications to Amazon Web Services, and it is the described behavior of Deploy on AWS, a plugin in the Claude marketplace.